**Q: We've put years into our deck themes and document styles. Will Claude for Google Workspace respect them?**

Anthropic says that it will. According to the company, Claude for Google Workspace, the beta add-on for Google Docs, Sheets and Slides, keeps existing formatting in three specific ways. When building slides, Claude works from the deck's theme. When writing, it follows your heading styles. Formatting that surrounds an edit is left intact. By Anthropic's description, then, new slides draw on the theme your deck already has, and the formatting around a changed passage stays as you set it.